**How do I make an artifact in Claude, and where does it go afterward?**

There are two ways to begin. You can ask for one in any conversation with Claude, for instance by requesting a slide deck or a document while you chat. Or you can start from the Artifacts tab. An artifact is anything Claude makes for you, such as a design, deck, document, or dashboard. Whichever route you take, the Artifacts tab is also where your work is kept: everything you've made is saved there, so that's the place to look when you want to come back to something.